**How do I make our automation the main source of Claude Tag settings?**

*Is there some switch that says "config comes from code, not clicks"?*

There is: Claude Tag read-only mode. It is an organization setting that limits manual changes to Claude Tag in both claude.ai and Slack. With it on, your pipeline becomes the main source of settings, where "pipeline" means the scripts or Terraform configuration that call the Claude Tag API. That API is in beta and limited to Claude Enterprise organizations.

Expect it to stop most manual changes, not every one of them. People can still edit what a Claude Tag Bundle holds, for example. A Bundle is what gives Claude access to things such as repositories, so that exception is worth knowing before you rely on the mode.